Since pulling the latest changes to a shared project, Colin gets a warning dialog each time he opens an interactive Claude Code session in his terminal:

```
Unknown hook event "PreSkillShellCommand" was ignored
```

A teammate added a hook to the project's settings file for `PreSkillShellCommand`, the event that runs before injected commands, the shell commands a skill executes while it loads. That event requires Claude Code v2.1.332 or later, and Colin is on v2.1.331. When the hook reaches a settings file before the update, an earlier version such as his opens each interactive terminal session with this dialog.

The warning points to a real gap, because his version runs injected commands without calling the hook. Colin should update to v2.1.332 or later and leave the teammate's entry in place. The team can avoid a repeat by updating before adding the hook.